# Two gates compared, and what follows them

The `supplier-escape-to-alternate-source` chain in Anthropic's Claude for Manufacturing plugin has exactly two approval gates, which are points where a person must act before the work proceeds.

| | Gate 1 | Gate 2 |
|---|---|---|
| Position | After step 2, root cause | Before step 4 sends |
| Subject | The supplier-caused determination | The request for quotation (RFQ) package |
| Requirement | A named human owner before the determination acts | Release by a person before anything reaches a supplier |

Gate 1 exists because the determination is a commercially significant claim. It names a vendor as the cause of a defect, and it sets off a search for an alternate source. The supplier-caused flag holds its own `approval_state`, and `supplier-quote-request` is instructed to check the gate. The mere existence of a flag is not treated as approval. If the flag is unapproved, it is reported as a finding in need of an owner and is not acted on.

Gate 2 guards an outbound package. That package combines the drawing and specification at the verified current revision with the demand picture, quality clauses, commercial terms and a response schedule designed to make bids comparable.

Release ends the chain, though the sourcing event continues under `supplier-quote-request`. That later work includes one email draft per supplier for the buyer to send, response tracking and chases, returned bids read into one shape and compared, and a recommendation. The decision belongs to the buyer, and the skill records who made it and when. None of that post-release activity counts as a third gate of the chain.